Running an analysis and then building the deck that presents it is a job that can be done in one session, according to Anthropic. What makes this possible is that context is carried from one application to the next while Claude works across Excel, PowerPoint and Word. This cross-application ability is described in the product overview of the Claude Cowork product guide.